A genuine double payment three weeks apart will pass unnoticed through a duplicate scan that only compares postings within 5 days. That short span is a trade-off: it finds the same charge entered twice without drowning a business owner in recurring weekly bills. To keep the limit visible, Claude should say what was scanned ("repeats within 5 days") and, for any vendor the owner has doubts about, look across a wider span rather than declare the vendor clean. The guidance belongs to month-end-prep, the reconciliation skill in Anthropic's Small Business plugin, which treats the window as a filter and not a guarantee.